**`--tmux` in the Claude Code CLI**

`--tmux` creates a tmux session for the git worktree that Claude Code starts in. It can't be used alone, because it requires `--worktree` (short form `-w`).

```bash
claude -w feature-auth --tmux
```

Where iTerm2 native panes are available, the flag uses them. Writing it as `--tmux=classic` gives you traditional tmux instead.